No-change session updates are how an administrator restarts the idle time on a self-hosted Claude Managed Agents server. The update session request is sent without any changes, once to every session that is idle or `paused`. Timing matters when the agent is paused. Let its status move from `pausing` to `paused` first, and hold the requests until the moment before the unpause request. Idle time can keep counting during a pause, and a session past its idle limit can lose its `/workspace` files soon after the agent is unpaused.